**I'm filling in a runbook for on-call engineers. What default time limits should I list for Claude calls made from Java?**

List two numbers for the Anthropic Java SDK, one for each kind of request.

- **Non-streaming requests:** these time out after 10 minutes by default.
- **Streams that have started:** these fail after 5 minutes pass with no data.

The two limits measure different things. The 10-minute figure applies to a non-streaming request, while the 5-minute figure concerns silence on a stream that is already under way. Both are defaults that your code may have overridden. A `timeout` such as `Duration.ofSeconds(30)` can be set on the client or on a single request, and a streaming request can change its no-data limit with `Timeout.builder().read(Duration.ofMinutes(15)).build()`. Check the service's configuration before publishing the runbook.